**Self-test: diagnosing self-hosted workers in Claude Managed Agents**

These exercises cover the beta self-hosted sandbox feature, where your worker claims work items and mounts any memory stores attached to a session.

**1.** Your custom-written worker is polling, yet `workers_polling` in the work queue stats reads 0. Why?

*Answer:* The figure includes only workers that send the `Anthropic-Worker-ID` header when polling, so add it. For a worker using an environment key, also confirm that `ANTHROPIC_ENVIRONMENT_KEY` and `ANTHROPIC_ENVIRONMENT_ID` are set on its host.

**2.** One memory store fails to sync, and another, which is read-only, refuses a write. Who learns of each?

*Answer:* The sync failure appears in the worker log and is not reported to the session. The refused write comes back to the agent as a tool error.

**3.** A Go worker returns `ErrSessionMemoryNoToken` and the work item fails. What are the two causes?

*Answer:* The per-session `secret` (`Secret` in Go) didn't reach the worker. Either your code failed to forward it, or memory stores on self-hosted sandboxes aren't enabled for your organization. The log text is `the work item carried no sessions token`. Forward the secret; if a worker that polls and runs sessions in a single process still logs it, contact support.

**4.** After you fix exercise 3, the session still shows `idle` with stop reason `requires_action` and no error event. What now?

*Answer:* That state, appearing shortly after a claim, means that the worker failed the work item over the mount. With the cause fixed, send a `user.interrupt` event to queue the work again; the next worker to claim it retries the mount.